Manual readings, lab results, values taken from a file, results of a calculation and test data can all be entered into Timebase Historian as time-series values, provided the tags that receive them already exist. Creating tags is a separate job that the `manage-tags` skill handles. For putting values into those existing tags, the Timebase Historian plugin in the Claude marketplace offers the skill `write-values`.